**Q: Agent hits its turn limit or budget. Does my Python script just finish normally?**

No, it gets an exception. In the Claude Agent SDK for Python, `max_turns` caps the agentic loop and `max_budget_usd` caps spend, both set in `ClaudeAgentOptions`. Exceeding either ends the run with a terminal error result and a non-zero CLI exit. The SDK surfaces that result to your code as a raised `ResultError` carrying the result's subtype, `error_max_turns` or `error_max_budget_usd`.

```python
from claude_agent_sdk import ClaudeAgentOptions, ResultError, query

options = ClaudeAgentOptions(max_turns=20, max_budget_usd=0.25)
try:
    async for message in query(prompt=prompt, options=options):
        ...
except ResultError:
    print("REVIEW-CYCLE-INCOMPLETE")
    raise
```

Those limits match the first run of the Claude Cookbook's scheduled repository reviewer. The budget stops a run once spend has already exceeded it, so a run can end over the cap.